**Q: I assumed the trade-study-report skill gives the decision memo the plugin's own polished look. Is that how it works?**

It doesn't. The trade-study-report skill in Claude for Manufacturing treats the decision memo as a controlled document: it follows the plant's own trade study template, per `../../shared/artifact-style.md`, and is never restyled. Where no template is on file, the skill uses a plain neutral format and says that the template is missing. The house artifact style applies to one thing only, a separate internal comparison view that the team refers back to in review. The memo itself stays out of that style.